The `ant` CLI and Anthropic's client SDKs can call the Admin API's Claude Academy enrollments endpoint, which lists members' records in Anthropic's courses on using Claude. Whichever of them you use must be the latest version. You also need an Enterprise Admin API key with the `read:academy` scope, and the endpoint is available only to Claude Enterprise organizations that don't have HIPAA readiness enabled.